After a Zoom user grants permission, the app holds an authorization code and still needs tokens. It obtains both an `access_token` (`expires_in: 3600`) and a `refresh_token` by posting the code and the redirect URI with its Base64-encoded client ID and secret:

```bash
POST https://zoom.us/oauth/token?grant_type=authorization_code&code={CODE}&redirect_uri={REDIRECT_URI}

Headers:
Authorization: Basic {Base64(ClientID:ClientSecret)}
```

If PKCE (Proof Key for Code Exchange) is in use, a `code_verifier` parameter goes into the request too. The Zoom plugin's zoom-oauth skill (anthropics/knowledge-work-plugins) lists this as Step 3 of User Authorization, the authorization code flow.